**Graph Maker: three kinds of graph from one plugin**

Graph Maker is a plugin listed in the Claude marketplace on claude.com. It was made by the developer Pagespool, and its purpose is to turn a user's numbers into a graph.

Pagespool's listing names three forms that the graph can take. The first is lines over time, which can carry a goal, a normal range and notes alongside the readings. The second is bars, which compare amounts with one another. The third is stacked bars, which show what a total is made of.

These forms answer different questions. A line follows how a quantity moves from one date to the next, a set of bars shows which amount is larger, and a stacked bar breaks one figure into its parts.

The listing also makes a two-part statement about how the plugin treats the data it is given: "A missing reading stays a gap, and no number is changed." By Pagespool's account, then, a series with one measurement absent is drawn with that point left empty, and the measurements that were supplied are kept as they are.

Graph Maker appears in the marketplace with the developer tier Verified. That label is given to plugins that come from developers whose identity Anthropic has verified.